**Q: My Team Chat bot keeps getting throttled by Zoom. I assume the fix is just to retry with backoff, right?**

Retrying with backoff is one of three fixes, so you have part of it. The rate-limits reference in the Zoom plugin's team-chat skill (partner-built, in Anthropic's knowledge-work-plugins repository) lists three remedies for a throttled Zoom Team Chat integration. First, add retries with exponential backoff, meaning each retry waits longer than the one before. Second, batch work where possible. Third, avoid calling list endpoints repeatedly, and cache their results instead of fetching the same list again. The reference also notes that limits vary by endpoint and account, so the point at which throttling starts may differ from one endpoint or account to another.